**Q: I've migrated between models plenty of times. For Claude Opus 4.5 I figure I swap the model ID, redeploy, and I'm finished. Anything wrong with that plan?**

It leaves out testing. The ID swap is one step: on the Claude API, you change the model in your requests from `claude-opus-4-5-20251101` to `claude-opus-5-5`, and other platforms use their own model IDs. Anthropic's Claude Opus 4.5 deprecation notice, dated November 23, 2026, also says there are other changes to test before retirement and that the migration guide lists them. Go through the guide and run those tests before the model retires on your platform. On the Claude API that date is January 22, 2027, and requests to Claude Opus 4.5 fail once it has retired there.